**Security limits that lapse silently after a migration**

Replacement controls need to be in place before Claude Desktop users start working in Claude Enterprise, because nothing on screen signals that earlier restrictions have ended. A key can remain in the deployed policy or profile and still have no effect on those users. This is true of most cloud provider settings, including the ones that limit permissions, plugins, and the browser.